# Timeline: From Exploration to Code in `/feature-dev`

In Anthropic's Feature Development Plugin, the implementation phase of the `/feature-dev` workflow depends on work that two agents did earlier. This timeline follows that work through three of the 7 phases.

**Phase 2, Codebase Exploration.** The `code-explorer` agent analyzes existing features in depth by tracing execution paths. It examines entry points and call chains, how data flows and is transformed, architecture layers and patterns, dependencies and integrations, and implementation details. What it hands back is a list of essential files to read, architecture insights, key components with their responsibilities, a step-by-step execution flow, and entry points given as file:line references.

**Phase 4, Architecture Design.** The `code-architect` agent produces feature architectures and implementation blueprints. Its attention goes to codebase pattern analysis, architecture decisions, component design, the implementation roadmap, and data flow and build sequence. Its deliverables are a build sequence with phases, an implementation map naming specific files, a complete component design, an architecture decision with its rationale, and the patterns and conventions it found.

**Phase 5, Implementation.** The two earlier phases now come together. The workflow has Claude read all relevant files identified in previous phases, follow the patterns discovered in Phase 2, and build to the architecture designed and chosen in Phase 4. It also calls for strict adherence to codebase conventions and for clean, well-documented code. Progress is tracked continuously, with todos updated as the work advances.